**What happens in Claude Code's auto mode after February 16, 2027 if the server can't check my session? Does everything just run?**

No. From that date, in a session without the server's checks, each action that auto mode would check either waits for your approval or is denied by Claude Code. Sessions in this position include ones using a non-Claude model, which Anthropic doesn't support; ones behind a gateway that doesn't forward what the checks need, such as the `anthropic-beta` header and the `safeguards` body field; and ones in a region that doesn't have the checks yet. On v2.1.337 or later, `-p` runs and background sessions are among the cases where Claude Code denies the action instead of asking.